**Q: Which Claude model came out on top in NRI's testing?**

Claude 3.5 Sonnet. Anthropic's case study on Nomura Research Institute (NRI), the Japanese consulting and IT solutions firm, lists top performance in NRI's internal benchmarks with Claude 3.5 Sonnet as one of its key results. These were NRI's own benchmarks rather than a public leaderboard. When NRI compares AI models, it builds custom tests from real Japanese business operations so that it can judge performance in practical settings. The case study reports the result as top performance and gives no scores for Claude 3.5 Sonnet or for the other models NRI evaluated.